Tomás manages the engineering budget for a language-tutoring startup. Before the team launches a new feature, he asks how much traffic the production workspace in their Claude API organization is allowed, and he wants the answer pulled by a script.

The Claude API's beta organization endpoints include List Workspace Rate Limits, which lists a workspace's rate limits. It is a `GET` request with the workspace's ID in the path:

```
GET /v1/organizations/workspaces/{workspace_id}/rate_limits
```

Tomás replaces `{workspace_id}` with the ID of the production workspace. If he doesn't have that ID, List Workspaces at `GET /v1/organizations/workspaces` lists the workspaces. Changing a limit is a separate operation, Set Workspace Rate Limits, which uses `POST` on a path that adds `{rate_limit_id}` at the end.